**I've got helper code for managing session threads in Claude Managed Agents. Can I reuse it unchanged on the threads a workflow run creates?**

Three assumptions in it may not hold. A workflow run (beta) executes a program that your agent wrote to run many agents, and its threads differ from the session's other threads:

- They are exempt from the session's child-thread limit, so leave them out of any count against it.
- They can't be stopped by thread ID.
- They can't be archived while their run is open. The request returns 400 with `error.details.error_code: "workflow_run_open"`, unless the server has already archived the thread.

You don't have to clean them up, because the server archives a run's threads. To halt their work, ask the agent to stop the run.